**Cloud work for the customer, Claude work for the platform**

Work on a customer-held key for Enterprise Frontier Safeguards (EFS) on Claude Platform splits along a clear line. The customer creates the key in their own cloud account, using the customer-managed encryption key (CMEK) guide for AWS KMS, Google Cloud KMS or Azure Key Vault. When that guide points them to Anthropic, they go to the platform that sent the instructions. The platform takes everything on the other side of the line, which is any Claude Console step and each part headed "In Claude."